The client-side digest is a hash that a Claude API application logs with each request: one of the canonical `system`, one of the name-keyed `tools`, and one of `messages` up to each replayed thinking block. These are the parts that the preserved-thinking check binds to a block on models such as Claude Mythos 5.2. Its use is locating the history edit behind a break. The request in which the digest changed is the request after the edit, and it can be found without the `anthropic-thinking-prefix-mismatch` header.